**Q: I added the Claude Managed Agents toolset with only a `type` field. Web access is opt-in, so the agent can't browse yet, correct?**

It can. A bare `{ "type": "agent_toolset_20260401" }` turns on all eight built-in tools, and `web_fetch` and `web_search` are among them. To start with them off, name both explicitly in the toolset's `configs`, the list of per-tool overrides:

```json
{
  "type": "agent_toolset_20260401",
  "configs": [
    { "name": "web_fetch", "enabled": false },
    { "name": "web_search", "enabled": false }
  ]
}
```

From there, flip an entry to `enabled: true` only if the job needs that tool: `web_search` for finding pages, `web_fetch` for reading a URL.